**Q: The Claude API accepted my request, so my `input_examples` must all match the schema, right? I was going to skip a test for that.**

Keep the test. `input_examples`, the array of sample inputs on a tool definition that shows Claude how to call the tool, isn't always checked. The Claude API usually returns a 400 for an example that is invalid against the tool's `input_schema`, but there are exceptions. For instance, it may not check when the schema uses `pattern`. An accepted request therefore doesn't prove that the examples are valid.

Validate every entry against `input_schema` yourself before sending the tool definition. If a property has a `pattern` constraint, your own check may be the only one that catches an example that breaks it.